**Q: Building a chatbot on the Claude API. Every conversation should be independent of the last. Should I still add the memory tool as good practice?**

No, leave it out. The memory tool lets an agent write notes to persistent external storage so that knowledge carries from one session to the next. When every session should start fresh, that persistence brings along cross-session state you don't want.

A user-facing chatbot with independent conversations is a clear case for skipping memory. The other two context-management primitives are separate decisions: compaction summarizes a conversation that has grown long, and tool-result clearing drops old, re-fetchable tool output. Add either of those only if your workload has the problem it solves.